The tax-prep skill in Anthropic's small-business plugin places a gate before Step 2, the step that produces tax materials. Nothing is calculated until the books in scope are settled. If items are still open, Claude is told to say what they are and what they do to the tax number. Should the owner proceed anyway, the open items become a stated assumption in the deliverable, not a footnote.